**Which models and headers does Anthropic's reminder-loop example use? I want to copy the request setup.**

The Python example for nudging an executor that under-uses the advisor tool (beta) runs `claude-haiku-5-5` as the executor, the model doing the task, and `claude-opus-5-6` as the advisor it consults. The advisor is declared in `tools` next to your own tools, and the beta header goes on every call in the loop, not only the first:

```python
client = anthropic.Anthropic()
tools = [
    {
        "type": "advisor_20260301",
        "name": "advisor",
        "model": "claude-opus-5-6",
    },
    # ... your other tools
]
messages = [{"role": "user", "content": "Build a concurrent worker pool in Go with graceful shutdown."}]

response = client.beta.messages.create(
    model="claude-haiku-5-5",
    max_tokens=4096,
    betas=["advisor-tool-2026-03-01"],
    tools=tools,
    messages=messages,
)
```

The roughly 7-point pass-rate gain that Anthropic measured for the nudge was on Claude Haiku 4.5.